**Is a two-state enum (`match` / `miss`) enough to model the cache diagnostics result?**

You need three states. Cache diagnostics compares a Claude API request with an earlier one to explain prompt cache misses, and the `diagnostics` field on the response `Message` takes one of these forms:

- `null`: the request omitted the `diagnostics` object, `previous_message_id` was `null`, or nothing diverged before the last cache breakpoint.
- `{"cache_miss_reason": null}`: the comparison hadn't finished when the response was serialized, so the result is pending.
- `{"cache_miss_reason": {...}}`: a reason with a `type` is attached.

A two-value enum would force the pending form into a bucket where it doesn't belong. The names need care too: `null` isn't always a match, and the populated types `previous_message_not_found` and `unavailable` mean that no comparison was produced.